**Making room under the 25-child-thread limit in Claude Managed Agents**

A multiagent session in Claude Managed Agents (beta) holds at most 25 child threads at once, each one an agent's workspace, and idle threads keep counting toward that number. To reclaim a place from a subagent that has finished, archive its thread. Nothing requires this step; its benefit is the freed place. With the Python SDK, pass the thread ID first and the session ID as a keyword to `client.beta.sessions.threads.archive`, then read the thread's status and archive timestamp from the result:

```python
archived = client.beta.sessions.threads.archive(thread.id, session_id=session.id)
print(archived.status, archived.archived_at)
```